Two points of improvement looked like enough to ship the new prompt for a furniture assembly helper running on the Claude API. Then the developer plotted the confidence intervals for the old and new versions, and they overlapped.

In the `/claude-api hillclimb` workflow, where an app is tuned repeatedly against a fixed eval, this outcome calls for a recommendation not to merge. The check applies to the delta on the test cases, the held-out ones not read during tuning. That delta counts as within noise of zero when the baseline and winner intervals overlap, or when a paired test over cases isn't significant.

The final report says so plainly, in words like "this didn't move the needle", and adds what would be tried with more budget. The helper's owner gets more use from that than from a marginal gain dressed up as a win.